Suppose a Python service builds a long user message and wants its token total first, so that it can decide whether to send the message as is. A response's `usage` property is available only after a request has been made. For a number in advance, the Anthropic Python SDK offers `client.messages.count_tokens()`: pass the model and the messages, then read `input_tokens` from the result.

```python
from anthropic import Anthropic

client = Anthropic()

draft = [{"role": "user", "content": "Summarize these meeting notes: ..."}]
count = client.messages.count_tokens(model="claude-opus-5-6", messages=draft)
print(count.input_tokens)
```